An admin who switches on a Slack or Salesforce integration for Claude has not handed Claude the whole company's data. Claude sees only what the individual user is already permitted to see in that tool. Enabling the integration org-wide is one of three conditions: the person's role must also include it, and the person must link their own account, unless managed authorization has been set up through the organization's identity provider. Anthropic calls this arrangement the three-gate model for Claude connectors.